A support ticket that passes through a top-level classifier and then a sub-classifier involves more than one classification, which can add delay before the ticket is routed. This latency is the cost of using a hierarchy of Claude classifiers. Developers choosing a model for such a cascade have a direct recommendation from Anthropic: use the fastest model, which is Haiku.